Partway through a Claude Code session, Anika often brings in a second repository. Her indexing script runs only when the session starts, so the newly attached folder is never indexed unless she remembers to run the script again.

She needs the `DirectoryAdded` hook event. A hook is a handler that Claude Code executes automatically at a given point in its lifecycle. `DirectoryAdded` fires when a working directory is added mid-session, and two routes trigger it: the `/add-dir` command and the SDK's `register_repo_root` control request. The second route matters to her teammate, whose program adds repositories through the SDK.

Anika attaches the indexing script to `DirectoryAdded` as a command hook that reads the event's JSON from stdin. This event differs from `CwdChanged`, which fires when the working directory changes, for example after a `cd` command.